**Permission mode evaluation in the Claude Agent SDK**

A permission mode in the Claude Agent SDK sets how much human oversight you want over an agent. It is configured as `permission_mode` in Python and `permissionMode` in TypeScript, with `acceptEdits` (auto-approve file edits) as one example value. The active mode is not applied in isolation. The SDK evaluates it together with your allow rules and deny rules, and it does so in a fixed order.